A developer at a logistics company exports coding-session transcripts into an internal search tool. Her error handler switches on `error.type`, and every 503 lands in the same retry branch, although some failures clear in seconds and others never seem to.

The Claude Compliance API's local session endpoints, which cover sessions that run on users' machines, return 503 with the type `overloaded_error` for four different conditions: the index is unavailable, captured content is unavailable, retention overrides cannot be evaluated, or session tags cannot be read. Matching on status and type is the normal rule for this API, but here the type is identical, so the message text has to separate them. Her handler should look for these phrases:

```text
index is temporarily unavailable
Captured content
retention overrides
tags of one or more sessions
```

Each phrase then routes to its own recovery path.